**Q: I'm writing a Claude Code mod and want it to summarize some text by itself, without bothering the main conversation. Can a mod talk to a model directly?**

Yes. The mods API, which every hook in a Claude Code mod receives as its first argument `$`, has two methods for sending a mod's own requests to a model. They are meant for small jobs such as classifying or summarizing text.

`$.model.complete` sends your prompt on its own, which fits a standalone summary of text that you supply. `$.model.fork({ prompt })` sends the current conversation with your prompt added at the end, which fits a job that depends on what the user and Claude have been discussing. For your case, start with `$.model.complete`, and reach for `$.model.fork` when the model needs to see the conversation.